A higher price per token can be largely offset when a more capable model finishes a task by doing less work. Anthropic gave this argument on November 12, 2026 to people who run Sonnet every day and save Opus for heavy analysis or complex projects, saying the habit is worth reconsidering. For research, analysis, and the writing or production of memos, reports, spreadsheets, and decks, Anthropic named one model to keep selected by default, which it called the "daily driver": Claude Opus 5.5.